A developer at a logistics firm runs a multi-turn agent on Opus. Every turn sends the same long material again, and he is about to move to a smaller model because the invoice keeps climbing.

Prompt caching on the Claude API is worth trying first. It reuses tokens on subsequent turns instead of reprocessing them, and the model stays the same. In the Claude Cookbook notebook "Cost Optimization on the Claude API" (August 9, 2026), an insurance-claims agent on Opus at high effort cost $0.2906 per task uncached. With caching on, two trials cost $0.1498 and $0.1512 per task ($1,498 and $1,512 per 10,000 tasks), roughly half, and both still passed 10/10 test claims.

These numbers describe that notebook's saved run on its own workload, and agent loops vary between runs. He should enable caching, rerun his test cases several times, and compare cost and pass counts.